# Decision guide: approve through the Admin API or enable in claude.ai?

Members have asked for a connector from the connector directory, and you want to say yes. You can call Approve Connector Request in the Claude Admin API, or an owner can enable the connector in claude.ai. These questions pick between them.

**Is the API open to the organization?** The Connectors API is a beta for Claude Enterprise organizations. It is unavailable to Claude Platform (Claude Console) organizations and to organizations with HIPAA readiness enabled.

**Does the organization already have a Connector for this listing?** If so, the API call fits well. It adds no new Connector and approves the waiting members against the one in place.

**Are the no-option settings acceptable for a new Connector?** The API enables it as an owner would with no options chosen: the listing's own name and URL, no managed sign-in and no RBAC Role assignment. Anyone whose role grants all connectors gains use of it straight away, so confirm that this is the access you intend before calling.

**Does one of three obstacles apply?** With no Connector yet for the listing, the API returns `400` in these cases:

- The connector needs enable-time input that only claude.ai's settings accept. The code is `connector_requires_setup`, and `details.setup` names the input.
- The organization once enabled the connector and later removed it. The code is `connector_previously_removed`.
- The organization has to accept legal terms whenever it enables a connector. The code is `legal_attestation_required`, and it applies to any connector.

Each of these goes to an owner. Enabling the connector in claude.ai approves the Connector Request as well.